**I heard a Claude API cost eval isn't valid under fifty cases. We have 25. Are we stuck?**

No. The fifty-case figure belongs to a different decision. Around fifty cases with at least five trials per configuration is the published bar for the final production cutover. To keep or revert an individual lever along the way, a frozen set of roughly 20-30 real requests is enough, on the condition that you repeat trials until the result stands clear of the noise. Your 25 will carry the per-lever work, and you can grow the set before cutting over. At either size, a single case flipping between pass and fail justifies neither keeping nor reverting a change.